**Lifecycle note: a telemetry destination from creation to audit record**

A telemetry destination is the OpenTelemetry endpoint to which Claude API tracing exports spans, the records of individual operations. Changes on December 15 and 16, 2026 touched each stage of its life.

**Creating it.** OpenTelemetry export left beta on December 16, 2026, and the telemetry destinations API dropped its requirement for the `telemetry-destinations-2026-08-11` beta header. (The Plugins API had made the same move on December 14, 2026 with `ce-plugins-2026-09-01`; requests that omit that header need a valid `anthropic-version` header.) A day before the export's exit from beta, on December 15, API tracing became available on Claude Models on Google Cloud (Anthropic managed). There, a person who holds the `roles/claude.admin` role adds the destination, using either the Claude Console or the Admin API, and the API then exports spans for requests to it.

**Receiving spans.** The set of traced work grew as follows.

| Date | Work traced | Span |
|---|---|---|
| December 15, 2026 | Requests to the OpenAI-compatible endpoint | `anthropic.chat.completions.create` |
| December 15, 2026 | Requests and notifications sent to your MCP servers | MCP client span |
| December 16, 2026 | Each advisor tool call to its model | `anthropic.model_request`, with the advisor's model and token usage |

**Leaving a record.** The Compliance API Activity Feed logs `platform_telemetry_destination_created` and `platform_telemetry_destination_updated` activities. From the change of December 16, 2026, these kept just three parts of each destination URL: scheme, host, and port if there was one, as in `https://collector.example.com`. The change was not retroactive, and activities recorded before it kept the URL whole.